Sofia wrote individual settings for 30 actuaries during setup, then nearly assigned Claude to all 900 employees of her insurance company. Her deployment of the Claude for Microsoft 365 add-in uses Bedrock direct, where the add-in authenticates through Microsoft Entra ID and calls Amazon Bedrock without intermediaries.

The assignment step in the Microsoft 365 Admin Center should match how configuration was written. "Entire organization" fits when all users share the same configuration. Because Sofia wrote per-user attributes, she selects "Specific users/groups" and matches exactly the people who were configured. Anyone else would open the add-in with no configuration. One caution applies to her path: for Bedrock direct, this assignment choice does not limit who can use the AWS role. Limiting who can assume the Bedrock role is a separate task.